Kwame leads a four-person security review team and would like the team's new agent project to have a place for helper agents, shortcuts and settings from day one. A colleague prefers to keep the project bare. The `/new-sdk-app` command, part of the agent-sdk-dev plugin in Anthropic's claude-plugins-official repository, allows either outcome, because this part of its setup plan for a Claude Agent SDK application is optional.

As the sixth and last item of the plan, Claude offers to create a `.claude/` directory for agents, commands and settings. It also asks whether the user wants any example subagents or slash commands. Since both come as an offer and a question, the user decides. Kwame can accept the directory and request examples, while his colleague can decline on a separate project.